Who added a document, when, and to which project can still be answered after the document is deleted; what it was called cannot, at least not from the upload record. In the Claude Compliance API, that record is the `claude_project_document_uploaded` activity. To establish that deletion caused a 404 like `No project document found with the provided id.`, first check whether the document is missing from the current list returned by `GET /v1/compliance/apps/projects/{project_id}/attachments`.